# Four things to ask a vendor before vaulting its key

An environment variable credential in a Claude Managed Agents (beta) vault shows sandbox code a placeholder. Managed Agents swaps in the real secret only in outgoing HTTPS requests to hosts that the credential allows. This credential type is available in cloud environments and not with self-hosted sandboxes. How well it protects a key depends partly on how the vendor's API behaves.

**1. Does the API read the key from a request header?**
If it does, set `injection_location` (`injectionLocation` in Java and PHP, `InjectionLocation` in C# and Go) to:

```json
{"header": true, "body": false}
```

Send both fields. Leaving the object out of a create request enables both locations, and an update alters only the fields it contains. If the API expects the key in the body, this setting sends it the placeholder and the request is rejected.

**2. Which exact hosts accept the key?**
Set the credential's `networking` (`Networking` in C# and Go) to `limited` and list those hosts. Avoid wildcards and shared-hosting domains. With `unrestricted`, the real secret goes into requests to any host that the environment lets the sandbox reach.

**3. Does any endpoint echo request headers?**
Responses arrive in the sandbox unredacted, so a service that returns the secret defeats the placeholder. Keep hosts that echo headers off the credential's list.

**4. Is the key exchanged for a token?**
A third-party token that sandbox code fetches with a stored secret also comes back unredacted. Fetch the token yourself and store it in the vault.

Another arrangement avoids these questions: when your application holds the vendor's key and runs the call itself, the agent needs no vault credential for that API.